Fatima has trained new paralegals for years, and she keeps a binder explaining how her firm lays out memos and names its files. A colleague suggests handing that know-how to Claude, and she asks what that would even look like.

Anthropic's own comparison for Agent Skills is close to her binder. It suggests thinking of Skills as custom onboarding materials that let users package expertise, "making Claude a specialist on what matters most to you."

In practice, a skill is a folder containing instructions, scripts, and resources. Fatima's memo conventions would become the instructions, and her sample layouts could be bundled as resources. Claude accesses a skill only when it is relevant to the task at hand, much as a new hire opens the binder to the page that fits the job.